**Q: To find how many people use Claude in our Team org, can I just add the users from Chat, Cowork, and Chat and Cowork unified?**

Don't add them. One person can be active in more than one product, so summing the lines can count the same member more than once. Use the overall active users count for the number of people. Adding the three lines together is the right method for spend, tokens, and messages, where Chat and Cowork unified (the reporting line for the new unified Claude experience) has to be included alongside Chat and Cowork. That method doesn't carry over to counting users.